An estate-sale cataloguing assistant was budgeted on a simple rule: one request, one model pass. Then its developer let the Claude Messages API shorten long chats automatically and assumed the shortening was free housekeeping.

It isn't free. Threshold compaction (beta, header `compact-2026-01-12`, turned on with a `compact_20260112` edit in `context_management`) has the API summarize older context partway through a request once input tokens reach a threshold. Producing that summary is an extra sampling step, and that step is billed and counts toward rate limits.

So the budget needs room for it, both in spend and in rate-limit headroom. The step's tokens show up as an entry with `"type": "compaction"` in the response's `usage.iterations` array. The top-level `usage.input_tokens` and `usage.output_tokens` leave them out.